A server that specializes in document operations is a natural home for instructions about formatting documents, since the task matches what the server is for. That match illustrates the guidance for choosing what to offer from a Model Context Protocol (MCP) server: relevance to the server's overall purpose, together with high quality and thorough testing. These criteria apply to MCP prompts, the ready-made instructions that a server provides for its clients.